A `PostToolUse` hook in Claude Code can auto-format code after writes and edits. Hooks run logic deterministically at points in the agent lifecycle. In this example, the `matcher` value `Write|Edit` targets the Write and Edit tools, and the inner `hooks` array holds one entry of type `command` that runs `bun run format || true`.

```
"PostToolUse": [
  {
    "matcher": "Write|Edit",
    "hooks": [{ "type": "command", "command": "bun run format || true" }]
  }
]
```